**Q: Does every request in a Claude batch need a different PDF? I thought batching was strictly one file per entry, no repeats.**

Repeats are fine. A single Message Batches API call can put several questions to one PDF. Encode the file to base64 a single time, reuse that document block across requests, and give every request its own `custom_id` and its own text prompt. With the Python SDK:

```python
import base64
import anthropic

with open("document.pdf", "rb") as f:
    pdf_data = base64.standard_b64encode(f.read()).decode("utf-8")

document = {
    "type": "document",
    "source": {"type": "base64", "media_type": "application/pdf", "data": pdf_data},
}
prompts = {
    "summary": "Summarize this document.",
    "charts": "Describe what each chart shows.",
}

client = anthropic.Anthropic()
message_batch = client.messages.batches.create(
    requests=[
        {
            "custom_id": custom_id,
            "params": {
                "model": "claude-opus-5-6",
                "max_tokens": 1024,
                "messages": [
                    {
                        "role": "user",
                        "content": [document, {"type": "text", "text": prompt}],
                    }
                ],
            },
        }
        for custom_id, prompt in prompts.items()
    ]
)
```